Whether an Investigational New Drug (IND) application is needed at all, how to prepare its content and format, and what safety reporting it demands are each matched to an FDA resource for Claude to consult. So are academic or investigator INDs (sponsor-investigator INDs), a general overview of the process, and the regulation 21 CFR 312. IND guidance for biologics from the FDA's CBER appears elsewhere, grouped with the Biologics License Application (BLA) pathway. These pointers belong to the clinical-trial-protocol skill in Anthropic's anthropics/healthcare repository.